**Q: Australia, Canada, Singapore: at-will or not?**

None of them, according to the hiring-review skill in Anthropic's employment-legal plugin, which treats at-will employment (termination by either party without cause or notice) as US-only. For Australia, the skill points to Fair Work Act minimum notice periods, unfair dismissal protections and the NES. For Canada, it lists common law reasonable notice, which can run to months, along with ESA minimums and exposure to wrongful dismissal claims. For Singapore and other APAC jurisdictions, it cites the Employment Act and contract-based protections. Offers in any of these places get the skill's non-US checks, such as whether the notice period meets the statutory minimum.